**`starting_at` and `ending_at` in the last second of a minute**

`starting_at` and `ending_at`, the range boundaries of the Claude API's beta Get Cost By Dimension endpoint (`GET /v1/organizations/analytics/cost`), treat one kind of timestamp specially. A value that falls in the last second of a minute counts as the start of the next minute. A time of 23:59:59, for example, is read as 00:00:00 of the following day. The rule holds for both parameters.